An IT coordinator at a logistics firm is making an inventory of the tools in each connector that his colleagues want to use with Claude. He has sorted the Zoom ones into meetings, files and collaborators, and a few names are left over that fit none of those groups.

Four of the leftovers form a group of their own. Zoom for Claude, the connector in the Claude marketplace for searching, recapping and acting on Zoom meetings, includes these capability tools:

```
capabilities_discover
capabilities_describe
capabilities_invoke_read
capabilities_invoke_write
```

They share the `capabilities_` prefix. One is named for discovering, one for describing, and two for invoking, with separate read and write versions: `capabilities_invoke_read` and `capabilities_invoke_write`. When he fills in his inventory, he should keep `capabilities_describe` apart from `search_describe_capabilities`, a similarly named tool that the connector's listing shows as its own entry.